**Empty-handed after a refusal: header problem or cache miss?**

Before debugging why a Claude refusal offered no credit, look at how the token is absent. If the value came back as `null`, the likeliest explanation is a request with no cache reads, though other causes exist. If the field never appeared, the first request needs the beta `fallback-credit-2026-07-01`, which enables fallback credit. Neither case blocks recovery, since the retry simply goes out with no token attached.